**Q: What will the live demos show in the Anthropic and Andela webinar on Claude connectors, and is there anything to do afterward?**

Two demos were named for "Connectors: put Claude to work in the tools you use every day," scheduled for December 18, 2026: finding the emails still waiting on your reply, and turning a daily spreadsheet into a report. These were given as examples among the live demos on everyday work, and all demo data is fictional. As a takeaway, attendees were set to receive a one-week challenge to put a connector, a link between Claude and a tool such as email, calendar, files or chat, to work on a task of their own.